The manifest behind a C2PA Content Credential on the Claude API's code execution output is cryptographically signed and embedded in the metadata of supported image, video, and audio files. It names Anthropic as the issuer and carries a timestamp. It also records this action description: "Claude provided this file at the request of a user and may have created or modified the file contents." Nothing about you, your organization, or your request is written into it.